**Machine-readable plugin eval results, and what they hide**

CI jobs that test a Claude Code plugin usually want a result document to archive. `claude plugin eval` can send one to stdout or save it at a path that ends in `.json`, but in that mode it prints neither progress lines nor the summary table. Diagnosing a low-scoring case is therefore easier in a local run that leaves the mode off, where the lines for each run and grader appear. The switch is `--json [path]`, off by default, in Claude Code v2.1.269 or later.